**Claude button backgrounds, text and hover colors**

Claude buttons for Claude Platform OAuth (beta) pair each background with one text color and one hover background. Developers choose the light or the dark version but may not alter these values.

| Version | Background | Text | Background on hover |
| --- | --- | --- | --- |
| Light | `#FFFFFF` | `#141413` | `#F5F4ED` |
| Dark | `#141413` | `#FAF9F5` | `#262624` |

The text color of each version stays the same during hover.